**Troubleshooting mutation errors in tres-invoice-bill-matching**

The tres-invoice-bill-matching skill, shipped in the TRES Finance plugin for Claude Code, documents four errors from the TRES mutations that link a sub-transaction to an ERP invoice or bill and adjust its fiat value. For any mutation error, it instructs Claude to display the message verbatim and offer a retry.

Three of the errors come from the match call, whose `matches` argument is a list of `SubTxMatchInput`:

```graphql
mutation Match($entityType: String!, $matches: [SubTxMatchInput]!) {
  matchApAr(entityType: $entityType, matches: $matches) {
    results { subTxId entityId depositAccountId }
  }
}
```

**`Invalid entity_type`.** The `entityType` was sent in uppercase. Valid values are `"invoice"` and `"bill"`.

**"Int cannot represent non-integer value".** A string was passed as `matches[].entityId`, which must be an integer. The other fields have their own types: `subTxId` is a string such as `"4548595830"`, while `depositAccountId` is the integer id of the ERP integration account.

**"One or more Bill IDs not found".** A bill number was passed as `entityId`, and it looks up nothing. The field needs the database `id` from `erpBills.results[].id` or `erpInvoices.results[].id`, not the human-facing `billNumber` or `invoiceNumber`.

**A "locked period" error.** This one comes from `setManualFiatValue(id, newFiatValue, currency)`, which receives the sub-transaction ID as `id`, the invoice or bill's `origAmount` as a string in `newFiatValue`, and `currency: "usd"`. It means that the accounting period containing the transaction is closed. Claude is to tell the user and not try to force the change.

The errors differ in consequence. `matchApAr` is the call that actually links the records, so when it fails, fiat alignment and ERP sync are moot.